A platform engineer at a law firm hears that an acquisition team is buried under thousands of seller documents in an online deal repository. She is asked whether review of the whole pile can run in batches behind the firm's own workflow engine.

Anthropic's GitHub repository anthropics/claude-for-legal includes a cookbook for this, `diligence-grid`. It is a Claude Managed Agent template for batch document review over a virtual data room (VDR), the online repository where deal documents are shared. The template shares its source with the `corporate-legal` plugin, and its directory is the Managed Agent cookbook for `POST /v1/agents`.

The repository describes its managed-agent templates as "cookbooks, not products." They are starting points that will not work out of the box until they are adapted, so she should plan to fit this one to the firm's document system, notification routing and review cadence.